Which Haiku model holds the status Active (latest), and when did it come out? The release date was October 7, 2026, and the model is Claude Haiku 5.5. A developer calling it through the Claude API uses this model ID:

```
claude-haiku-5-5
```

Among Claude Fable 5.2, Claude Opus 5.6, Claude Sonnet 5.6, and this Haiku release, it has the fastest comparative latency, and it is meant for jobs like routing and extraction at high volume.